**We're nervous about false positives on day one of Inference hooks. If our server is down or denies too much in shadow mode, do users get stuck?**

No. Shadow mode in Inference hooks (Claude Enterprise) sends live traffic to your AI security server, which gets what you chose to check and returns verdicts exactly as it would when enforcing. A deny blocks nothing, though: the request proceeds to the model even if your server denies it or can't be reached.

That makes it the place to tune a policy against your organization's real traffic before enforcement starts. One exception involves the beta file checks: with **Check files** on, a few files are still refused in shadow mode.